Dana, a support engineer learning Python, has started writing string-splitting code to pull a document ID out of addresses like `docs://documents/plan.md` on her MCP (Model Context Protocol) server. It feels fragile, and she suspects there is a better way.

There is. A templated resource is an MCP resource whose URI contains parameters, and the MCP Python SDK parses those parameters from the URI automatically. It passes them to the function as keyword arguments, so each name in the template becomes a function argument:

```python
@mcp.resource(
    "docs://documents/{doc_id}",
    mime_type="text/plain"
)
def fetch_doc(doc_id: str) -> str:
    if doc_id not in docs:
        raise ValueError(f"Doc with id {doc_id} not found")
    return docs[doc_id]
```

Here `{doc_id}` in the URI matches the `doc_id` argument. Dana deletes her splitting code and uses the value she receives.